**Reference card: scheduled deployment states in self-hosted Claude Managed Agents**

A scheduled deployment starts sessions on a schedule, and each attempt is recorded as a run. When sessions stop appearing on a self-hosted Claude Managed Agents server, open the runs first and look for an error, then match the state.

| State | How it got there | What restores sessions |
|---|---|---|
| Paused | A resource it uses, such as an environment or a vault, is archived or missing, or an MCP server host is blocked | Its creator fixes the error and unpauses it |
| Archived | Its agent was archived | A new scheduled deployment that uses an active agent |
| Active, runs show an error | The schedule is still going, but each run fails | Fixing the error that the runs report |

Three cases show how the rows differ. A teammate archives a vault that a nightly job depends on: the server pauses the job, and the person who created it has to repair the problem and unpause it. Someone archives the agent instead: the server archives the scheduled deployment as well, so you create a replacement. In the third case the state still reads active, which can be misleading, since every run continues to fail for as long as the reported error stands.

No row fits when the runs contain no error at all. Check two things then. If your servers were busy or down, that explains runs that came late or were skipped. If your server relies on your own authorization service, schedules don't run there.